**Engagement shifts and case flips**

Engagement shifts and case flips are two forms of evidence that connect an eval score delta to its cause when hill-climbing a Claude-powered app against a fixed eval. An engagement shift is a change in how often the mechanism being tuned came into play. A case flip is a specific case whose outcome changed, visible in the traces. Every delta in the loop should rest on evidence of this kind, and a delta that lacks it should be distrusted.